Typing "deploy this Next.js app to example.com" or "show VPS metrics for the last 24 hours" into Claude Code is enough for Claude to choose a suitable tool or deployment skill for Hostinger. The same goes for "create an A record pointing example.com to 1.2.3.4" and "deploy my static site to Hostinger". These are example prompts for the Hostinger Connector plugin, which is driven by descriptions of what the user wants, so no command list has to be learned.